New objects showing up in your bucket are the sign to look for when confirming that Enterprise Frontier Safeguards (EFS) is set up on Claude Platform with a single user profile for your whole application. Timing matters for this check: approval of the profile comes first, and real traffic comes last. Between those two points, send test requests to verify the setup.